Anthropic's Terminal-Bench 3 score for a model is a raw pass rate: the share of 148 attempts that passed, from two runs over the benchmark's 74 tasks on Claude Managed Agents in August 2026. Single runs swing by 5 to 11 points. These runs used Terminal-Bench version 3.0, so the scores are not comparable with the public Terminal-Bench leaderboard. Nor are they comparable with the Terminal-Bench 4.0 results in the Claude Opus 5.5 system card, which come from Claude Code at `max` effort.